**Q: I'm new to Anthropic's customer-support plugin. When I run /draft-response, does it go straight to writing, or is there a process behind it?**

There is a process, and writing comes third. The /draft-response skill lays out a workflow of five steps, in this order:

1. Understand the context.
2. Research context.
3. Generate the draft.
4. Run quality checks.
5. Offer iterations.

The first two steps have Claude work out who the customer is and what the situation involves, then gather background. The quality checks are meant to happen before the draft is presented to you, and the offers to revise it come after you have seen it.